Quarters of startup work shrink to weeks with AI, across all four stages a company passes through: Idea, MVP, Launch and Scale. The founder's task stays what it always was, which is finding a real problem, building a solution to it and scaling that into a company that matters; only the route differs. That argument comes from Anthropic, in the chapter titled "Same job, new rules" of "The Founder's Playbook: Building an AI-Native Startup."